Removing one credential from a Claude Managed Agents vault on Claude Platform on AWS is done with `DELETE /v1/vaults/{id}/credentials/{id}`. A policy author might reach for `DeleteVault`, but the IAM action that permits this call is `UpdateVault`, which also allows credentials to be created, updated and archived. Credential routes rely on the actions of their parent vault, so listing at `GET /v1/vaults/{id}/credentials` or fetching `GET /v1/vaults/{id}/credentials/{id}` requires `GetVault`.